A summer camp's developer knows that `localhost` normally means "this container", so she expects one container forwarding to `localhost:8080` to miss its neighbor entirely. She is about to rewrite the address in the setup that connects the camper-roster MCP server to Claude.

The address is correct. In the Docker Compose stack for MCP tunnels on Claude Platform (research preview), traffic reaches the proxy through cloudflared, and three settings line up:

```yaml
# docker-compose.yaml, cloudflared service
command: tunnel --no-autoupdate run --url http://localhost:8080
network_mode: "service:mcp-proxy"
```

```yaml
# config/mcp-proxy.yaml
listen_addr: ":8080"
```

The proxy listens on port 8080, and `--url` tells cloudflared to forward there. The `network_mode` line places cloudflared inside the network namespace of the `mcp-proxy` service, so `localhost:8080` in the cloudflared container reaches the proxy. Both install paths, programmatic and manual, use this arrangement.